**Q: Financial Modeling Suite example skill: which folder, which Python files?**

The folder is `custom_skills/creating-financial-models`. In the Claude Cookbook notebook "Building custom Skills for Claude" (October 15, 2025), that skill includes `dcf_model.py`, the discounted cash flow (DCF) valuation model, and `sensitivity_analysis.py`, the sensitivity analysis framework. The folder name differs from the display name "Financial Modeling Suite", which is supplied at upload time. The notebook's Python code builds the path like this:

```python
from pathlib import Path

SKILLS_DIR = Path.cwd().parent / "custom_skills"
modeling_skill_path = SKILLS_DIR / "creating-financial-models"
```

Before uploading, the notebook checks `modeling_skill_path.exists()`. If the directory is missing, it prints a warning asking you to make sure that `custom_skills` contains the `creating-financial-models` folder.